A strategy consultant advising an auto parts supplier wants to know which of three carmakers runs most efficiently. His draft prompt to Claude reads "Pull all financial data for Tesla, Ford, and GM." That wording could bring back thousands of data points, irrelevant metrics among them, and a focused comparison would be difficult to conduct in that pile.

Claude's financial analysis works better when the request states which metrics, which period and what purpose:

```
For Tesla (TSLA), Ford (F), and GM, retrieve only automotive revenue and gross margins for the last 4 quarters to compare operational efficiency
```

This version limits retrieval to two metrics, automotive revenue and gross margins, over four quarters. It also tells Claude the goal is a comparison of operational efficiency. The consultant receives only the figures that the operational comparison needs.